# Three limits on a faster Claude API application

Shortening a wait is an optimization under constraints. A candidate change to a Claude API application can make the target wait shorter and still be rejected, because it breaks a limit on quality, on a second wait or on cost.

## Quality

Latency changes can alter what the model answers, so each such change is judged against a quality bar on the project's eval, the test set that scores the application's output. Unless someone decides otherwise, the bar is a score no worse than today's, allowing for normal run-to-run noise. A team may accept lower quality in exchange for speed. The floor is then a number the team names, and if it names none, the eval's passing score serves as the floor. Without an eval, timings are labeled "quality not checked".

## A second wait

Applications often have more than one wait that people watch. Time to last token covers the whole task, including every model call and tool run. Time to first visible output ends when the first text or tool call appears, after any thinking. A change can improve one and harm the other: the task finishes sooner, yet the first output arrives later. The default worst acceptable value for that second wait is today's value.

## Cost

Some levers (changes made for speed) are paid. They are a larger model, a higher effort level, fast mode, concurrent subagents, hedged requests, keep-alives, pre-warming and a longer cache duration. Each is assessed by setting what it would add against the current cost per task. A "no extra cost" limit applies to the total per task, so a paid lever may be tried alongside savings, such as fewer output tokens, that could cover it. The pairing counts only if its measured total stays within the limit and quality holds.